Before wiring anything into his booking application, a freelance developer wants a quick terminal check that his Claude API key can retrieve the user profiles in his client's organization. He has no SDK installed, only a shell with the key stored in the `ANTHROPIC_API_KEY` environment variable.

One curl command to the List User Profiles endpoint, `GET /v1/user_profiles`, is enough:

```bash
curl https://api.anthropic.com/v1/user_profiles \
    -H 'anthropic-version: 2026-10-21' \
    -H "Authorization: Bearer $ANTHROPIC_API_KEY"
```

The first header sets `anthropic-version` to `2026-10-21`. The second sends the key as a bearer token in `Authorization`. With no query parameters, the request returns the first page: up to 20 profiles, newest first, in a `data` array, along with a `next_page` cursor that is `null` when there are no more results.